An operations engineer at a translation agency needs a cleanup script that sees every document uploaded by any translator, so it can delete the stale ones. Run under her own `developer` account on the agency's self-hosted Claude Managed Agents server, the script finds only part of the collection.

File access in the Files API, which is in preview on self-hosted servers, depends on the caller's role. Administrators and the server API key reach every file, so a server-wide job should run as an administrator or with the server API key. With that access, the script can list files, read their metadata and delete them. Uploads can't be downloaded, so the script should not plan on fetching the originals.

Listing or reading files requires the `self-hosted-files-2026-12-09` beta, and the server returns a `400` error without it. With cURL, the beta goes in the `anthropic-beta` header.